**`planning_text.replace` for editing Claude's plan**

`planning_text.replace(old, new)` is how the Claude Cookbook notebook "Generate synthetic test data for your prompt template" edits the plan Claude wrote for generating test cases. It is Python's ordinary string replacement, applied to the stored plan. The notebook's example swaps in a phrase asking for numbered entries. Your own plan may use slightly different wording, in which case the call needs to be rewritten so that its first argument matches text that is actually there.

```python
planning_text = planning_text.replace(
    "each with a question and answer format",
    "each with a question and answer format and associated number.",
)
```